A developer who wants tighter control over an agent can use a traditional prompt-and-response workflow. One who would rather state a goal can define outcomes and success criteria and let Claude evaluate its own work and iterate until the criteria are met; as of the April 8, 2026 launch, that option was in research preview and required requesting access. Both modes belong to Claude Managed Agents, which Anthropic built specifically for Claude.